**Code review question: what habits should I look for in a teammate's PR to keep our Claude prompt cache working?**

Look for three things. All follow from how Claude API prompt caching works: it matches on an exact prefix, and a byte change invalidates whatever follows it.

1. **A frozen system prompt.** Its text should be the same on every request. A `Date.now()` call or a UUID interpolated into it silently invalidates the cache.
2. **A deterministic tool order.** Tool definitions should come out in the same sequence every time. A varying tool set or non-deterministic key ordering also breaks the match.
3. **Deliberate placement of volatile content.** Anything that changes per request invalidates what sits after it, so its position should be a conscious choice. Ask the author what comes after each value that changes.